The `headers` dict for a raw HTTP Claude API request with OpenTelemetry trace context is built in Python in two steps. First come three entries written by hand: `x-api-key` read from the `ANTHROPIC_API_KEY` environment variable, `anthropic-version` set to `2026-10-21`, and `content-type` set to `application/json`. Then `TraceContextTextMapPropagator().inject(headers)` adds `traceparent` for the span that is active.

```python
import os

from opentelemetry.trace.propagation.tracecontext import TraceContextTextMapPropagator

headers = {
    "x-api-key": os.environ["ANTHROPIC_API_KEY"],
    "anthropic-version": "2026-10-21",
    "content-type": "application/json",
}
TraceContextTextMapPropagator().inject(headers)
```